Helen is on the IT help desk. A developer says a company-wide change to Claude Code's configuration hasn't reached his laptop, and she wants to see what his machine last received.

The place to look is `~/.claude/remote-settings.json`, Claude Code's cached copy of the server-managed settings for the organization. If the file contains only the following, the organization has configured none:

```json
{}
```

The file is present only when the session fetches server-managed settings, so it can be absent. Claude Code checks for updates at startup and hourly during a session, so a session that has been open since before the change may not have checked yet, and starting a new one triggers a check.

Claude Code deletes the file when the user logs out. The retention sweep, which clears session data older than `cleanupPeriodDays`, doesn't remove it.